In the Claude API's context editing beta (`context-management-2025-06-27`), which clears stale tool results from a long transcript, `exclude_tools` is the setting where you list a tool whose results you want to protect. It matters on Claude Opus 5.6 and Claude Sonnet 5.6, because these two models get no warning before tool results are cleared. Listing the tool is one of two options. The alternative is to test that the model saves the information it needs to memory in time, before the clearing happens.